# Tutorial: one Amazon Bedrock bearer token, tried from the shell, Python and Go

A bearer token is an alternative to AWS credentials for calling Claude on Amazon Bedrock. It suits corporate teams that need access without managing AWS credentials, IAM roles or account-level permissions. This tutorial uses one token three ways against the `bedrock-runtime` endpoint.

**Step 1: the `ant` CLI.** Claude Opus 5.6 is a Covered Model, so confirm first that you meet its data retention requirement.

```bash
AWS_BEARER_TOKEN_BEDROCK="your-bearer-token" \
  ANTHROPIC_BEDROCK_REGION=us-west-2 \
  ant messages create \
    --model us.anthropic.claude-opus-5-6 \
    --max-tokens 1024 \
    --message '{role: user, content: "Hello!"}'
```

With the token variable present, `ant` uses it in place of the default AWS credential chain. Leave `ANTHROPIC_API_KEY`, `ANTHROPIC_AUTH_TOKEN`, any `ant` profile, Workload Identity Federation variables and other cloud platforms' settings unset, because they outrank the region and can redirect the request.

**Step 2: Python.** This step calls Claude Opus 4.6. Models numbered 4.6 or lower don't support API version `2026-10-21` on Bedrock, so install the last major SDK version before it: `pip install -U "anthropic[bedrock]<2"`.

```python
from anthropic import AnthropicBedrock

client = AnthropicBedrock(api_key="your-bearer-token", aws_region="us-west-2")
message = client.messages.create(
    model="us.anthropic.claude-opus-4-6-v1",
    max_tokens=1024,
    messages=[{"role": "user", "content": "Hello!"}],
)
print(message.content)
```

Passing the token in code is optional, since the SDK also picks up `AWS_BEARER_TOKEN_BEDROCK` when it resolves credentials from the environment.

**Step 3: Go.** The token is wrapped in a provider from `github.com/anthropics/anthropic-sdk-go/bedrock` and placed in an `aws.Config` from `github.com/aws/aws-sdk-go-v2/aws`.

```go
cfg := aws.Config{
	Region:                  "us-west-2",
	BearerAuthTokenProvider: bedrock.NewStaticBearerTokenProvider("your-bearer-token"),
}
client := anthropic.NewClient(bedrock.WithConfig(cfg))
```